A marketing director at a regional furniture retailer has noticed that shoppers now ask AI assistants which sofa brand to buy. She knows how her company ranks in ordinary web search, but she cannot say whether AI-written answers mention it at all, and she wants a way to measure that and then change it.

AthenaHQ is built for this question. It is a Generative Engine Optimization (GEO) and Answer Engine Optimization (AEO) platform, and its purpose is measuring and improving how brands appear across AI answer engines. The measuring side includes analytics such as mention rate, citation rate and share of voice, and the improving side includes workflows for briefs, drafts and content. AthenaHQ also has a plugin listed in the Claude marketplace, through which authorized users can analyze visibility and manage their AthenaHQ workspace from Claude.